# Study Notes: Where Isolation Fits in Defense in Depth for Claude Agents

Defense in depth means layering several controls for additional protection. For a Claude Code or Agent SDK deployment in a high-security environment, the layers to choose from include:

1. Container isolation
2. Network restrictions
3. Filesystem controls
4. Request validation at a proxy

Your threat model and operational requirements determine which of these to combine.

**What the container layer contributes.** A container isolates the agent through Linux namespaces. It gets a separate view of three things: the filesystem, the process tree and the network stack. The kernel is not separate, because the container shares the host's.

**How the isolation choices rank.** Four technologies trade security strength against performance and operational complexity.

*By isolation strength:* gVisor and VMs (Firecracker, QEMU) are excellent, provided the setup is correct. Sandbox runtime is good, with secure defaults. Docker containers have no fixed rating, since their strength is setup dependent.

*By performance overhead:* sandbox runtime is very low, Docker containers are low, gVisor is medium/high, and VMs are high.

*By complexity:* sandbox runtime is low, Docker containers and gVisor are both medium, and VMs are medium/high.

**Check your understanding.**

*Which option combines the lowest overhead with the lowest complexity?* Sandbox runtime.

*What separates gVisor from Docker containers if both have medium complexity?* gVisor offers excellent isolation with correct setup at medium/high overhead, while Docker containers offer setup-dependent isolation at low overhead.